# How to Revoke a Claude API Key with curl

These steps turn off a Claude API key for good by calling the Revoke API Key endpoint, `POST /v1/organizations/api_keys/{api_key_id}/revoke`. There is no way to reverse the result, so check the target before you send anything.

**1. Set the ID of the key to revoke.** The endpoint has one path parameter, the string `api_key_id`, which holds the ID of the API key.

```bash
API_KEY_ID="apikey_01BcDeFgHjKmNpQrStUvWxYz"
```

**2. Keep the two variables apart.** In the command below, `$API_KEY_ID` names the key that will be revoked, and `$ANTHROPIC_API_KEY` is the credential that goes in the `Authorization` header of the call.

**3. Send a POST with an empty body.**

```bash
curl https://api.anthropic.com/v1/organizations/api_keys/$API_KEY_ID/revoke \
    -X POST \
    -H 'Content-Length: 0' \
    -H 'anthropic-version: 2026-10-21' \
    -H "Authorization: Bearer $ANTHROPIC_API_KEY"
```

The command carries no JSON payload, and it declares that with `Content-Length: 0`. The `anthropic-version` header is an optional string for this endpoint; the value shown here, `2026-10-21`, is the one in Anthropic's example request.

**4. Look at the HTTP status.** A 200 response means that the call succeeded. A 5xx response, meaning a status code in the 500 range, leaves the outcome open: the key might still work. In that case, run the same command again instead of assuming that the key is off.